The Claude Enterprise Analytics API leaves earlier activity as it was counted: the session-counting change that Anthropic announced on Nov 20, 2026 doesn't recount it. The API also doesn't say which rule counted a given chat, whether the old one based on a move into a Cowork cloud sandbox or the new one based on Claude's Bash commands and file creation or edits each UTC day.